Both variants of Claude Models on Google Cloud, the Anthropic managed one and the Google managed one, offer pre-send token estimates at stable status. So do Microsoft Foundry, Claude Platform on AWS, Amazon Bedrock and the Claude API, as well as Amazon Bedrock (bedrock-runtime), where the capability is delivered by Amazon Bedrock's own `CountTokens` API. Zero data retention (ZDR) eligibility applies too, though Covered Models are subject to restrictions. The feature with this reach is token counting.